**Q: Making a whole new document for a 10 mm change feels like clutter to me. Can I tell Claude to just update the old model when quoting with rfq-to-quote?**

You can ask, but the rfq-to-quote skill in Claude for Manufacturing tells Claude to decline in one line and save as new. On Path B, which adapts a different part's model to a customer's drawing, the prior model is never overwritten, edited in place or saved.

The geometry estimate records both models. It is emitted with:

```
origin: adapted_from_prior
```

The `base_model_ref` field holds the prior model and its version, while `document_ref` holds the new document.